`claudemcpcontent.com` is the parent domain for interactive widgets in Claude Desktop and claude.ai. Both apps display some tool results within a conversation as these widgets, and the MCP Apps that certain connectors provide are one example. Each widget loads from a generated subdomain of `claudemcpcontent.com`, not from a single fixed hostname, which matters when an administrator writes network allowlist rules.